**Q: We maintain a huge enterprise codebase, and a colleague mentioned Blitzy. What does it do, and where does Claude come in?**

Blitzy describes itself as the first autonomous software development platform built for large, complex enterprise codebases. Its listing in the Powered by Claude directory on claude.com lays out the process in steps: the platform ingests millions of lines of code, maps every dependency, and then orchestrates thousands of specialized agents to plan, build and validate production-ready code. According to that listing, Claude powers the core of the process. Claude's role runs from relationally mapping entire codebases to writing, refining and testing code, after which the code is handed back to engineers. Blitzy is tagged under Coding tools.